"Set up your organization" is the first stage of offering Enterprise Frontier Safeguards (EFS) to your Claude customers, which is in beta. It has three parts: accept the terms, connect your bucket, and create your workspaces. The stage is performed once. Amazon Bedrock has a separate guide for EFS setup, and Claude Models on Google Cloud (Google managed) has different setup steps that replace the standard ones.